**The MCP skill-loading flow**

Loading a skill with a file manifest in the Model Context Protocol (MCP) Skills extension starts when the model or the user selects it by server and URI. The host reuses an entry from `skills/list` or calls `skills/get`, then retains the entry. It obtains any required user approval for the skill and manifest. Next it reads `SKILL.md` with `resources/read` and verifies byte size, digest, and frontmatter. Finally it loads the verified instructions into the model along with their server origin.